**`.UseFunctionInvocation()` in the C# MCP client**

`.UseFunctionInvocation()` configures a Microsoft.Extensions.AI `IChatClient` for automatic tool (function) invocation. In the C# example client for the Model Context Protocol (MCP), which uses `claude-haiku-5-5`, this means that a tool request from Claude is handled by the client: it calls the tool on the MCP server and sends the result back to Claude. The method sits between `.AsBuilder()` and `.Build()`.

```csharp
using var anthropicClient = new AnthropicClient(new() { ApiKey = builder.Configuration["ANTHROPIC_API_KEY"] })
    .AsIChatClient("claude-haiku-5-5")
    .AsBuilder()
    .UseFunctionInvocation()
    .Build();
```